**Q: I assumed the Fable limit reset in Claude clears all my weekly usage, whichever model I spent it on. Is that right?**

No, the weekly part is narrower than that. A Fable limit reset, one of the limit resets Claude occasionally gives to eligible plans, returns only the weekly usage you spent on Fable models. Weekly usage that went to other models stays where it is.

The five-hour limit is treated differently. If your account has a five-hour limit, the Fable limit reset refills it completely, and that includes usage you spent on other models. So if you split your week between Fable models and others, you recover the Fable share of your weekly usage plus a full five-hour limit.